The Claude Code Analytics API returns daily per-user Claude Code metrics programmatically for Claude Console (API) organizations and is called with an Admin API key. The Console dashboard is the other per-user reporting option, showing spend and lines accepted per member. Neither covers usage on Amazon Bedrock, Google Cloud's Agent Platform, or Microsoft Foundry.